**Handoff memo: taking over the Security posture feed connector**

Welcome aboard. You now own the connector that copies Security posture events from the Compliance API into our security information and event management (SIEM) system. These events are Activity Feed activities, and each one logs a change to an attestation, the value that our organization saves for a security control on the Security posture page.

**Access.** Reading works only after the Compliance API has been enabled. The connector authenticates with a Compliance Access Key, which has to meet two conditions. It must cover the organization, and it must hold one of two scopes: `read:compliance_activities` or `read:org_audit`. Either scope is enough, so check for one of them whenever you replace the key.

**History has a starting point.** People will ask why our oldest attestations have no events. The feed contains nothing for changes made before it began recording these activities for the organization, and it will never add them afterward.

**Periods with the API off stay empty.** If the Compliance API is turned off for a week, attestation changes from that week get no activities, even once it is back on. Rerunning the connector cannot recover them, because the feed does not backfill.

**Silence is not evidence.** Apart from those gaps, the feed can in rare cases miss a change of any kind. When you find no activity for a control, say that none was recorded rather than that nothing changed.

**One request to decline.** Someone may ask for a detection rule that fires whenever the Security posture page itself is turned off or on. The feed does not record every such toggle, so that rule would not be dependable.